**Sixty seconds left: when a Zoom token is refreshed**

More than 60 seconds of remaining life is the condition for reusing the token stored under `zoom:s2s-token` in the Zoom plugin's distributed meeting fallback architecture example. With 60 seconds or less left, or with nothing cached, a new token is fetched only after taking the lock `zoom:s2s-token:refresh`, which expires after 10,000 ms:

```ts
const gotLock = await this.lock.acquire('zoom:s2s-token:refresh', 10_000);
```

Whether the fetch succeeds or throws, the `finally` block frees it:

```ts
await this.lock.release('zoom:s2s-token:refresh');
```

That cache-then-lock logic is `TokenBroker.getToken()`.